**"An error occurred": returned string or raised exception**

"An error occurred" opens two different failure messages in Anthropic's Python customer support chatbot for the Claude API. When `messages.create` throws, the exception is caught and converted to a dictionary, and the chatbot returns its text as an ordinary string:

```python
except Exception as e:
    return {"error": str(e)}
```

```python
if "error" in response_message:
    return f"An error occurred: {response_message['error']}"
```

When the call succeeds but no usable text block is found, nothing is returned and the code raises:

```python
raise Exception("An error occurred: Unexpected response type")
```